**A 10-minute limit and no prompts when creating machines from Claude Desktop**

Ten minutes is all the time a machine-creation tool gets when Claude Desktop launches it, after which Desktop stops it. The tool also gets no terminal and no input, so a user has no way to answer a sign-in prompt during the run. Users of a tool that requires signing in should open a terminal and do that first. Both limits apply to the program set in the `command` field of an `sshHostCommands` entry.